# Anatomy of a deployment run object

The beta List Deployment Runs endpoint of the Claude API (`GET /v1/deployment_runs`, part of Managed Agents) answers a successful request with status 200 and a JSON object. That object wraps the results in an array named `data` and adds a cursor named `next_page` for pagination. Every element of the array describes one run, meaning one firing of a deployment.

A run has eight fields: `id`, `agent`, `created_at`, `deployment_id`, `error`, `session_id`, `trigger_context` and `type`. The value of `type` is always `"deployment_run"`. Three groups of fields answer the questions that a reader usually brings to a run history.

**Which agent ran?** The `agent` field is a snapshot of the agent at fire time. It contains an `id`, the type `"agent"` and a numeric `version`:

```json
{"id": "agent_011CZkYqphY8vELVzwCUpqiQ", "type": "agent", "version": 1}
```

**Why did it fire?** The `trigger_context` field records the cause. A run fired by the deployment's cron schedule has the type `"schedule"` and a date-time called `scheduled_at`:

```json
{"scheduled_at": "2019-12-27T18:11:19.117Z", "type": "schedule"}
```

A manually started run has the type `"manual"` instead.

**Was a session created?** The fields `session_id` and `error` are mutually exclusive. On success, `session_id` is populated and `error` is null. On a creation failure, `session_id` is null and `error` is an object with a `type`, such as `"environment_archived_error"`, and a human-readable `message`. Anthropic's placeholder sample response shows values in both fields at once, but a real run has exactly one of the two set.